**The five reference groups of the Zoom REST API skill, compared**

According to the `build-zoom-rest-api-app` skill in the partner-built Zoom plugin (repository `anthropics/knowledge-work-plugins`), its `references/` directory holds 39 files covering all Zoom API domains. They are sorted into five groups.

| Group | What it covers |
|---|---|
| Core APIs | Meetings, users, webinars, cloud recordings, reports, accounts |
| Communication | Team Chat, chatbots, Zoom Phone, Zoom Mail, Zoom Calendar |
| Infrastructure | Zoom Rooms, SCIM 2.0 provisioning APIs, rate limit details, QSS (Quality of Service Subscription) |
| Advanced | GraphQL API (beta), AI Companion, authentication, and OpenAPI specs, Postman and code generation |
| Additional API Domains | Events, Scheduler, Tasks, Whiteboard, video management, Video SDK REST APIs, Marketplace app management, commerce and billing, Contact Center, quality management, workforce management, healthcare, auto dialer, number management, Revenue Accelerator, Virtual Agent, Cobrowse SDK, Cloud Room Connector, Clips |

The groups differ in size. Core APIs has six files, Communication has five, and Infrastructure and Advanced have four each. Additional API Domains is the largest, and it also holds `references/zoom-docs.md`, which collects Zoom docs and source references.

They differ in kind as well. Core APIs and Communication are organized around resources and products, such as webinars or Zoom Mail. Infrastructure and Advanced mix products with cross-cutting topics, such as rate limits and authentication.

Some filenames are abbreviations. The Cloud Room Connector APIs are in `references/crc.md`, Quality of Service Subscription is in `references/qss.md`, and SCIM 2.0 provisioning is in `references/scim2.md`.